When `Invalid model parameter` comes back from Claude in Microsoft Foundry, look at both the application and the Foundry portal. In the application, set `model` (named `Model` in the C# and Go SDKs) to your deployment name, which is the model ID only if you kept the default. In the portal, verify that a deployment with that name exists and that its configuration is correct.